**I assumed the `ant` CLI passes my key in `X-Api-Key`, which is what our proxy looks for, yet the proxy doesn't see it. What's going on?**

`ant`, the command-line tool for the Claude API, sends your API key in the `Authorization` header. For a proxy or gateway that requires `X-Api-Key`, take two steps:

1. Add the line `X-Api-Key: <key>` to `ANTHROPIC_CUSTOM_HEADERS`, the environment variable for extra request headers (latest `ant` version required).
2. Unset `ANTHROPIC_API_KEY` and `ANTHROPIC_AUTH_TOKEN`, so that the CLI doesn't send `Authorization` as well.

Note that with `--profile`, an `X-Api-Key` line in that variable is ignored unless you pipe a key or token to the command.